**Will moving from Claude Opus 5.5 to Claude Opus 5.6 raise my bill or change my limits?**

*I assume the newer Opus costs more. What differs on the spec sheet?*

The base price is unchanged, and so are the headline limits:

| Spec | Claude Opus 5.5 | Claude Opus 5.6 |
| :-- | :-- | :-- |
| Context window | 1M tokens | 1M tokens |
| Max output (synchronous Messages API) | 128K tokens | 128K tokens |
| Input / output per million tokens | $4 / $20 | $4 / $20 |
| Thinking | Adaptive, always on | Adaptive, always on |
| Default effort (Claude API) | `medium` | `medium` |
| Reliable knowledge cutoff | June 2026 | October 2026 |

Among these specs, only the last differs. The reliable knowledge cutoff is the date through which a model's knowledge is most extensive and reliable, and Claude Opus 5.6 extends it by four months.